Claude Code fixes some close-but-incorrect key names before running a task tool, mapping `id` or `task_id` to `taskId` and `active_form` to `activeForm`. The Claude Agent SDK message stream does not reflect that repair and shows what the model emitted. TypeScript code therefore reads these inputs with fallback chains: three candidates for the task ID on `TaskUpdate`, and two for the active label on either `TaskCreate` or `TaskUpdate`.

```typescript
if (block.name === "TaskCreate") {
  const input = block.input as { subject: string; activeForm?: string; active_form?: string };
  console.log(input.subject, input.activeForm ?? input.active_form);
} else if (block.name === "TaskUpdate") {
  const input = block.input as { taskId?: string; id?: string; task_id?: string; activeForm?: string; active_form?: string };
  console.log(input.taskId ?? input.id ?? input.task_id, input.activeForm ?? input.active_form);
}
```